Hackathon judges get five minutes per project, so a judging tool gives them an agent that reads each team's repository. Judges add thoughts as they occur, and the developer wonders whether three quick requests need three sessions or a merged prompt.

One session is enough. Claude Managed Agents (beta) queues user events on the server and handles them in order. In this TypeScript pattern, `openStream` and `sendMessage` are helper functions that open the session's SSE event stream and post a user message:

```ts
const stream = await openStream(sessionId);
await sendMessage(sessionId, "Summarize the README");
await sendMessage(sessionId, "Actually also check the CONTRIBUTING guide");
await sendMessage(sessionId, "And compare the two");
```

Reading `stream` shows the agent answering all three as one coherent turn. The stream opens first because it delivers only later events. A `user.message` gets a 400 at `budget_reached` or `requires_action`, though with async tools the latter usually accepts it.